An astronomy club's observing assistant printed an entire night of telescope logs, tens of thousands of lines, and the next request to the Claude API was rejected.

With the bash tool (`bash_20250124`), the application runs Claude's commands and returns the output in a `tool_result` block. The API doesn't truncate tool results, and an oversized request is rejected, so the application should shorten large outputs itself to avoid token limit issues. A Python helper:

```python
def truncate_output(output, max_lines=100):
    lines = output.split("\n")
    if len(lines) > max_lines:
        truncated = "\n".join(lines[:max_lines])
        return f"{truncated}\n\n... Output truncated ({len(lines)} total lines) ..."
    return output
```

Output of `max_lines` lines or fewer passes through unchanged. Anything longer is cut to its first `max_lines` lines, 100 by default, followed by a note giving the total line count, so Claude is told that the log continued.